**A subagent's `autoCompactWindow`**

`autoCompactWindow` is a subagent setting in Claude Code for the auto-compaction window. Version 2.1.312 (October 27, 2026) changed how it interacts with the `CLAUDE_CODE_AUTO_COMPACT_WINDOW` variable: it became able to lower the window that the variable sets, a case in which it previously had no effect. The setting works in one direction only, because it still never raises that window.